"Make it shorter," a product manager tells Claude after reading a draft of her launch memo. It's a reasonable request, but she actually has two particular complaints: the memo opens with background that her team already knows, and it ends without telling anyone what to do.

Specific feedback works better with Claude than vague feedback. "Make it shorter" is fine, while "Cut the first two paragraphs and make the conclusion more action-oriented" is better. The second version names which text to remove and what the ending should accomplish, so Claude doesn't have to work out which parts she dislikes. When refining a draft from Claude, she now points to the passage in question and states the change she wants.